The install command finished without complaint, yet a chemistry teacher's quiz generator still can't find the capability she upgraded for. She has reread her Python code three times, restarted her notebook, and begun to suspect that the announcement was wrong.

A simpler cause is more probable. When you've upgraded the Anthropic Python SDK (the `anthropic` package) to the latest version but aren't seeing new features you expected, your Python environment is likely still using an older version of the package. What matters is the copy that the running program loads.

Before rewriting anything, she can ask the notebook itself which version it is using at runtime:

```python
import anthropic

print(anthropic.__version__)
```

An older number than the one she installed points to the environment, and the upgrade needs to be applied to the environment that runs the quiz generator.